**Canary: definition and response**

"Canary" names a one-case eval run in the `/claude-api hillclimb` loop, where a Claude-powered app is edited and re-scored on a fixed eval each round. It is due ahead of any pass that is expensive or that will run unattended. Two things from the case are compared with the baseline's profile: errors and latency. When they come back degraded, the round is held, and the full pass is not spent under those conditions.